# How to start a campaign brief with `/campaign-plan`

The campaign-plan skill belongs to the Marketing plugin in Anthropic's knowledge-work-plugins GitHub repository. It generates a full marketing campaign brief covering objectives, audience, messaging, channel strategy, a content calendar, and success metrics. Use it when planning a product launch, a lead-gen (lead generation) push, or an awareness campaign, when you need a week-by-week content calendar with dependencies, or when a marketing goal has to become a structured, executable plan.

**1. Install the plugin.** It is primarily designed for Cowork, Anthropic's agentic desktop application, and also works in Claude Code.

```bash
claude plugin marketplace add anthropics/knowledge-work-plugins
claude plugin install marketing@knowledge-work-plugins
```

**2. Trigger the skill.** Run `/campaign-plan`, whose argument hint is `<campaign objective or product>`. Asking to plan, design, or build a marketing campaign also triggers it.

**3. Supply the core inputs.** The skill tells Claude to gather these and to ask before proceeding if they are missing:

- The campaign goal is the primary objective, such as driving signups, increasing awareness, launching a product, generating leads, or re-engaging churned users.
- The target audience is the group that the campaign is aimed at.
- The timeline is the campaign's duration plus any fixed dates, such as a launch date.

**4. Decide whether to give a budget.** A budget range or tier is optional. Without one, the skill directs Claude to write a channel-agnostic plan and to note where budget allocation would matter.

**5. Add context if you have it.** Optional details include the product or service, key differentiators, previous campaign performance, brand guidelines, and geographic focus.